To learn how many people in a Team or Enterprise organization have used a Claude plugin recently, open the plugin's page. It reports a count of people, covering the last 30 days, under the label **Adoption**. Keep two limits in mind when reading it: the number is refreshed daily, and members who use older versions of the Claude desktop app or Claude Code may not be counted.